Accurate usage tracking and cost reconciliation are two jobs of the Usage and Cost API, a legacy API supported for Claude Console organizations. For tracking, it supplies precise token counts and usage patterns, which means a team need not depend solely on counting tokens from responses. For reconciliation, it lets finance and accounting teams match their internal records with Anthropic billing.